A backend developer asks Claude Code for help with two jobs: building a streaming app with her own tools, and setting up an agent that must produce a finished report. She wants to know what guidance ships with the product. Claude Code 2.1.271 updated the bundled `claude-api` skill in two ways that match her jobs.

For streaming custom tools, the skill now enables `eager_input_streaming`. For Managed Agents work that is deliverable-shaped, meaning work aimed at producing a deliverable, the skill now starts with `user.define_outcome`. The first update concerns her streaming app and the second concerns her report agent. The skill is bundled with Claude Code, so both updates came with that release.